Tour scripts for a walking-audio-guide company are drafted in bulk each winter, nobody reads them until spring, and the largest cities need about 220,000 tokens in one piece. The developer currently splits those into halves and pays full price for Claude Opus 4.7.

The Message Batches API helps on both counts. Input and output tokens for Claude Opus 4.7 are discounted 50% there. A job of 8 million input and 4 million output tokens costs $140 at the base $5 / $25 per million, and $70 as a batch.

Batches can also raise the max output from 128K to 300K tokens, enough for a 220,000-token script. This higher ceiling is in beta and applies only when the `output-300k-2026-03-24` beta header is sent. Synchronous Messages API requests to Claude Opus 4.7 stay at 128K.